An out-of-reach latency change is one that targets a part of a Claude API workload other than the part where the time is actually spent. A proposed change can be in this position even when it sounds sensible. When someone brings such an idea, the right order is to try it first, without steering them toward something else or running a whole optimization procedure at them. If the wait turns out to sit somewhere the change can't touch, a measured number from the workload is what demonstrates it.